**I clicked Turn off risk detection in the console of our self-hosted Claude Managed Agents server. Is the feature completely off now?**

The checks have stopped, which is what **More actions** and then **Turn off risk detection** does. Turning the feature off on the server is a second step: set `serve: false` under `risk_detection` in the settings file and apply the change.

Order matters for that second step. First resume any paused agents that you want to run again, because the console can't resume them afterward. On Docker Compose, also look in `.env` for a `CMA_RISK_DETECTION__SERVE` line, which overrides the settings file. Delete it and follow the Docker Compose restart step.